**Vendor link or regular EFS application: how do I pick?**

One question settles it: did a vendor ask you to apply? If your company uses Claude inside a software vendor's product, say a coding assistant or a customer support tool, and that vendor asked you to apply for zero data retention or Enterprise Frontier Safeguards (EFS, in beta), apply from the link that the vendor gives you. If no vendor asked, follow "Apply for Enterprise Frontier Safeguards" instead. The vendor's link opens the Verification Portal, Anthropic's site for applying to programs. Expect different vocabulary once you're there, since the portal refers to your vendor as a "platform" or "partner".